**Comparison: create tools and delete tools in the stub plugin for Claude**

stub is an accounting plugin for Claude. Its Claude marketplace listing says that users can do any accounting operation via MCP (Model Context Protocol), and that an operation possible in the stub application is possible by AI. Among the tools, or named operations, shown on that listing, two families are easy to set side by side: those that start with `create_` and those that start with `delete_`.

| Family | Tools named in the listing |
|---|---|
| Creation (six) | `create_account`, `create_asset`, `create_bank_account`, `create_folder`, `create_income_expenses_bulk`, `create_tag` |
| Deletion (ten) | `delete_client`, `delete_clients_bulk`, `delete_document`, `delete_document_line`, `delete_expense`, `delete_income`, `delete_journal_entry`, `delete_message`, `delete_product`, `delete_supplier` |

The two families mostly name different things. Accounts, assets, bank accounts, folders and tags appear on the creation side. Clients, documents, document lines, journal entries, messages, products and suppliers appear on the deletion side.

Income and expenses are the one subject that shows up in both. A single creation tool, `create_income_expenses_bulk`, carries both words in its name, whereas deletion is split between `delete_income` and `delete_expense`.

Each family has exactly one listed tool ending in `_bulk`. For creation it is `create_income_expenses_bulk`, and for deletion it is `delete_clients_bulk`, which sits next to the singular `delete_client`.

Documents receive two deletion tools in the stub listing, `delete_document` and `delete_document_line`, the first naming the document and the second naming a line.